**Q: My manager mentioned that Wordsmith cut big contract reviews from about four days to about four hours using Claude. Do I have that number right?**

The reported time is minutes, not hours. According to Anthropic's case study of Wordsmith, a legal technology company serving in-house legal teams, its Claude-powered platform processes 400-page contract bundles with 300-point compliance checks in 4-5 minutes. Your starting figure is close: a single review bundle could hold 400 pages across multiple agreements, and analyzing it against compliance playbooks previously took paralegals three to four days. The case study's headline version of the comparison is "4 minutes instead of 4 days."